A nonprofit's board secretary has to draft the agenda for next month's meeting. The relevant points are scattered through weeks of earlier exchanges, and she is not sure which questions still need raising.

The Meeting Prep feature of Zoom AI Companion, Zoom's AI assistant, covers this task. As described in Anthropic's case study on Zoom, Claude analyzes previous communications and, from them, helps craft agendas and pose questions for future meetings. The case study says the feature enhances meeting productivity and could potentially reduce the overall time spent in meetings; the reduction is presented as a possibility. Time spent in meetings was a key concern in the Morning Consult survey that Zoom commissioned.